**Worked example: one pull request under the claude-cookbooks link-review command**

Suppose a pull request to the anthropics/claude-cookbooks repository changes two files, and Claude is given the repository's link-review command, `.claude/commands/link-review.md`, with a prompt that lists only the first file. The command's instructions settle the scope: only files explicitly listed in the prompt are reviewed, and Claude is told not to search for or review others. The second file stays out of the review.

Imagine that the listed file has four links. One is an internal link written as a relative path, and another is an HTTPS link to a stable, reputable external source. Both match the command's best practices, which call for HTTPS where possible, relative paths for internal links, and stable, reputable sources for external ones. The third link uses HTTP, and the fourth is broken.

The command's report format has three categories, and the four links sort into them as follows:

- ✅ marks valid and well-formed links, so the first two links go here.
- ⚠️ marks links that might need attention. HTTP instead of HTTPS is the command's own example, so the third link goes here.
- ❌ marks broken or problematic links that must be fixed, which covers the fourth link.

Once the summary is written, the command directs Claude to publish it as a pull request comment:

```
gh pr comment $PR_NUMBER --body "your review content"
```

The text of the review takes the place of "your review content". Had all four links looked good, the command would have asked for a brief confirmation instead.